**Q: Our Ruby project is on SDK 1.40.0 and already uses Managed Agents webhooks. Surely deployments are in there too?**

They aren't in that version. The Anthropic Ruby SDK added support for Claude Managed Agents deployments in version 1.48.0, released on 2026-06-09, along with environment variable credentials.

Your webhooks work because they shipped about a month earlier. Version 1.39.0 (2026-05-06) added Managed Agents multiagents, outcomes, webhooks and vault validation. Version 1.40.0 falls between those two releases: it comes after the 1.39.0 features and before deployments. Move to 1.48.0 or later for deployments or environment variable credentials. Webhook events for agents and deployments came later still, in 1.53.0 (2026-06-30).